**Q: In Claude for Government, where are routing rules for SCIM directory groups managed? Also, can I check which organization a particular person would end up in?**

Both are on the full **Identity and access** page. Routing rules decide which organization a person lands in at sign-in, and the ones that match directory groups pushed over SCIM are managed on that page rather than in the Routing step of the tenant setup wizard.

The same page has a preview tool for testing where a specific email address would land. It's a useful check, because a new person who matches no routing rule cannot sign in at all.